Some coding work has a clear finish line, such as every test passing, and takes several turns to reach it. Claude Code handles this kind of work by letting the user state the finish line as a completion condition. Claude then loops from turn to turn for as long as that condition remains unmet, and the looping lasts until it becomes true. The command that sets the condition is `/goal`:

```
/goal the tests pass
```